`behavesAs`, a field on an `inferenceModels` entry in Claude Desktop on third-party (3P) 4.29.0 or later, names the Claude model behind a gateway routing alias. If that model has a native 1M context window, as Claude Sonnet 5 does, new sessions on the alias assume its window:

```json
{
  "inferenceModels": [
    {
      "name": "acme-claude-sonnet",
      "behavesAs": "claude-sonnet-5"
    }
  ]
}
```

Once users relaunch Claude Desktop and start a new session on the alias, that session goes past 200K tokens without compacting. Declare this only if the model accepts the larger requests.